The `messages` array should be identical for every model that serves one routed Claude API conversation under preserved thinking, where replayed thinking blocks are checked against the conversation before them. A single exception applies: a model that rejects `role: "system"` messages gets the array without them. In plain Python, the filter produces a copy for that model only:

```python
outgoing = messages
if model_rejects_system_messages:
    outgoing = [m for m in messages if m["role"] != "system"]
```